A district technology specialist testing lesson tools wants to know what teachers receive if the printable layout can't be built in their session.

Anthropic's `k12-lesson-differentiation` skill spells out the sequence and the fallback. Claude creates a Design canvas, which holds a lesson's printable pages, from the Design type with just the lesson title, and writes the artboards afterwards. If no document became Design pages, it skips the canvas. The reply to the creation step contains the Design type's own instructions and the canvas link, and Claude follows those instructions to write the canvas's data and format each artboard.

Reading and writing that data may need a second tool, which Claude is told to load before deciding it can't write. If the canvas can't be created or written to, every document becomes a Word file made with `rendering/docx.md`, and no canvas is mentioned.